**Q: Our organization is already set up with zero data retention on Claude Platform. Can I pick any of the newest models without thinking about it?**

Don't assume so. If your organization uses zero data retention, check the data retention requirements before you choose either Claude Opus 5.6 or Claude Fable 5.2. Those are the two models in the latest lineup that carry this caution.

It is easy to overlook, because Claude Opus 5.6 is the recommended starting model for most workloads and Claude Fable 5.2 is the choice for demanding reasoning and long-horizon agentic work. A team following the normal selection advice will probably land on one of the two. With zero data retention in use, make the requirements check part of model selection, ahead of committing to either model.